**Confirming that permitted bash calls run in a slash command**

A correct date, the echoed text and clean debug logs are the three signs that inline bash works in a Claude Code slash command. To produce them, the command file grants both tools in its frontmatter and calls them in its body:

```markdown
---
description: Test bash execution
allowed-tools: Bash(echo:*), Bash(date:*)
---

Current date: !`date`
Test output: !`echo "Hello from bash"`
```

The testing-strategies reference of plugin-dev's command-development skill saves this example as `.claude/commands/test-bash.md` and invokes it as `/test-bash` during Level 6, Bash Execution Testing.